**Q: Type definitions are nice, but what does a filled-in MCP resource list actually look like?**

Below is an example `ListResourcesResult`, the object a server returns as the result of `resources/list` in the Model Context Protocol 2026-07-28 schema:

```json
{
  "resultType": "complete",
  "resources": [
    {
      "uri": "file:///project/src/main.rs",
      "name": "main.rs",
      "title": "Rust Software Application Main File",
      "description": "Primary application entry point",
      "mimeType": "text/x-rust",
      "icons": [
        {
          "src": "https://example.com/rust-file-icon.png",
          "mimeType": "image/png",
          "sizes": ["48x48"]
        }
      ]
    }
  ],
  "nextCursor": "eyJwYWdlIjogM30=",
  "ttlMs": 600000,
  "cacheScope": "private"
}
```

It lists one Rust file with a 48x48 PNG icon. The `nextCursor` token signals that more resources may be available. `ttlMs` hints that the list stays fresh for 600000 milliseconds, and the `"private"` scope limits cache reuse to the same authorization context.